**Q: What fields does the built-in toolset entry take in a Managed Agents `tools` array?**

In Claude Managed Agents, the prebuilt tools (bash, file operations, web search and so on) are granted through an `agent_toolset_20260401` entry in the agent's `tools` array. That entry has three fields. `type` is the only required one, and its value is `"agent_toolset_20260401"`. `default_config` is optional and applies to every tool in the set; its shape is `{ "enabled": bool, "permission_policy": {...} }`. `configs` is also optional and holds overrides for individual tools.

```json
{
  "type": "agent_toolset_20260401",
  "default_config": { "enabled": true, "permission_policy": { "type": "auto" } },
  "configs": [{ "name": "web_fetch", "enabled": false }]
}
```